Two Messages API requests that leave settings at their defaults can run at different levels if they go to different Claude models: `high` on Claude Fable 5.2 or Claude Sonnet 5.5, and `medium` on Claude Opus 5.5. The setting in question is the effort parameter, which governs the amount of thinking, tool calling, and self-verification. A lower level is usually cheaper per task and is often faster, but the task and the model together determine how much accuracy is given up.